# Side by side: Helm, Argo CD and kubectl for the Claude Enterprise MCP tunnel chart

Three methods put the tunnel stack on Kubernetes. They differ in where the verified chart is pinned and in how the engineer knows that the work is done.

| Method | Pinning | Completion |
| --- | --- | --- |
| Helm | `<chart-version>@<chart-digest>` in the chart reference | `rollout status` |
| Argo CD 3.1 or later | Digest in `targetRevision` | Pods are Ready |
| Argo CD before 3.1 | Exact version in your own registry | Pods are Ready |
| `kubectl apply` or Kustomize | Chart rendered to `rendered.yaml` | `rollout status` |

**Helm.** The release name has to contain `mcp-tunnel`. A script must halt if the digest is empty, since Helm would then install whichever chart the registry serves.

```bash
helm install mcp-tunnel \
  oci://us-docker.pkg.dev/anthropic-public-registry/charts/tunnel:<chart-version>@<chart-digest> \
  -n mcp-tunnel \
  -f values.yaml &&
  kubectl -n mcp-tunnel rollout status deployment/mcp-tunnel
```

**Argo CD 3.1 or later.** Set `repoURL: oci://us-docker.pkg.dev/anthropic-public-registry/charts/tunnel`, `path: .` and `targetRevision: <chart-digest>`, and place the values under `helm.valuesObject`. A version in `targetRevision` lets the registry decide which chart is deployed.

**Argo CD before 3.1.** These releases use a source with a `chart` field, which takes a version and never a digest. Copy the verified chart to a registry that you control and that has immutable tags, then set the exact version.

On any Argo CD release, the **Your own CA** option (you create the certificate authority and its key lives in the deployment) adds a second sync with `setup.skip: true`. Without it, later setup runs can hand running pods a certificate that the tunnel doesn't trust.

**kubectl or Kustomize.** These work only with the **Your own server certificate** option. Run `kubectl apply -f rendered.yaml` or apply the file with Kustomize, then run `kubectl -n mcp-tunnel rollout status deployment/mcp-tunnel`.